# How to handle tool calls in a Python PTC agent loop

With programmatic tool calling (PTC) in the Claude API, Claude writes code that calls your tools from the code execution environment, but your client still executes those tools. These steps follow the Claude Cookbook tutorial of November 24, 2025, which uses the Anthropic Python SDK (0.72 or later) and `client.beta.messages.create` with the beta `"advanced-tool-use-2025-11-20"`.

**Step 1: record the assistant turn.** On `stop_reason == "tool_use"`, append `response.content` to `messages` before any results.

**Step 2: run each requested tool.** For every `BetaToolUseBlock`, take the name, input and ID, and call your local function. Here `tool_functions` maps tool names to Python functions.

**Step 3: turn the return value into a string.** A non-empty list that starts with a string is joined by newlines, other dicts and lists become JSON, and everything else passes through `str()`.

**Step 4: reply once.** Gather all `tool_result` blocks in one list and send them as a single user message.

```python
if response.stop_reason == "tool_use":
    messages.append({"role": "assistant", "content": response.content})
    tool_results = []
    for block in response.content:
        if isinstance(block, BetaToolUseBlock):
            tool_name = block.name
            tool_input = block.input
            tool_use_id = block.id
            result = tool_functions[tool_name](**tool_input)
            if isinstance(result, list) and result and isinstance(result[0], str):
                content = "\n".join(result)
            elif isinstance(result, (dict, list)):
                content = json.dumps(result)
            else:
                content = str(result)
            tool_results.append(
                {"type": "tool_result", "tool_use_id": tool_use_id, "content": content}
            )
    messages.append({"role": "user", "content": tool_results})
```

**Step 5: leave the loop on anything unusual.** The tutorial expects only `"end_turn"` and `"tool_use"`. For any other stop reason it prints the reason and returns the text of the first `BetaTextBlock`, or `f"Stopped with reason: {response.stop_reason}"` when no text block exists, without sending another request.